A single `bundle add` command gives a Ruby project access to Claude Platform. Once the library is required, the program makes a client, sends Claude Opus 5.6 one user message with a 1024-token maximum, and reads the `content` of the message that comes back. The gem being added is `anthropic`, the Anthropic Ruby SDK hosted on RubyGems.

```bash
bundle add anthropic
```

```ruby
require "anthropic"

client = Anthropic::Client.new
message = client.messages.create(
  model: Anthropic::Model::CLAUDE_OPUS_5_6,
  max_tokens: 1024,
  messages: [{ role: "user", content: "Explain what a haiku is." }]
)
puts(message.content)
```